One hour is the longest that an OAuth token issued for a Claude Enterprise organization can keep working once its owner has been signed out, and almost always it fails at once. Any app that depended on the token, whether Claude Code or something from a third party, needs a new sign-in. The call that ends these organization tokens is the Admin API's member sign-out, `POST /v1/organizations/users/{user_id}/sign_out`, which is in beta.